**input_tokens with prompt caching on**

`input_tokens` in a Claude Messages API response leaves out the cached prefix once prompt caching is on. The cached prefix is the part of the request, up to the `cache_control` cache point, that the API stores for cheaper rereading. A request's true input total is therefore the sum of three counts:

```
input_tokens + cache_read_input_tokens + cache_creation_input_tokens
```

Reading `input_tokens` alone understates how much input a cached request carried.